Trying to mark a Safety Case as harmless or unclear through its category list doesn't work in Anthropic's beta Safety Cases API. A harmless case is reported by setting `determination` to `no_violation`, with the category list omitted or empty. The respond request fails with a 400 error when `policy_categories` contains either of two values: `benign` or `undetermined`.